Smaller models performed closer to larger ones than BrainLogic's team had expected, according to Juan Olloniego, the company's Head of Engineering. His observation came from running Zapia, BrainLogic's AI assistant on messaging apps in Latin America, and it is recorded in Anthropic's customer case study. The small model whose reasoning he judged to be high quality was Claude Haiku.